**On our bare-metal box I ran the SPIRE JWT fetch from my admin login, figuring an admin can get any token. Result: `no identity issued`. What gives?**

SPIRE cares about which process is calling, because the SPIFFE Workload API attests the caller against a registration entry. An unattested host shell gets `no identity issued` from `spire-agent api fetch jwt`, and that is the most common failure when verifying SPIFFE federation with the Claude API.

On bare metal or a VM, rerun the command as the user or process that matches the entry's `unix:` selectors. For a Kubernetes entry, run it inside a pod that satisfies the entry's selectors and has the agent socket mounted, for example through `kubectl exec`.